**`WorktreeCreate` without `WorktreeRemove`: the git fallback**

A `WorktreeCreate` hook in Claude Code creates the isolated working copy and returns its path. If no `WorktreeRemove` hook is configured alongside it, Claude Code falls back to git for a removal when you exit the worktree session or when Claude calls the `ExitWorktree` tool. It removes the returned path as `git worktree remove --force` would. A worktree that git recognizes is removed. One that git doesn't recognize, such as a copy your hook made with a non-git version control system, stays on disk.